**Missing fields, old marks and double counting**

Exposure can be counted twice when a fund and its lookthrough decomposition (the fund broken into its constituents) land in one table, or when an account thought to be held away already shows through the primary connector. Private and illiquid holdings, priced less often than public ones, may carry an as-of date materially older than everything around them. Positions can also arrive without cost basis, quantity or an asset-class/sleeve tag, and these are flagged rather than silently dropped from drift or tax math. The portfolio-rebalance-review skill in Claude for Financial Advisors covers these cases with its Duplication, Staleness and Completeness checks.